**If I had to bet on one cause for a refusal surviving Claude API fallback, which should I pick?**

Bet on every model having declined. Fallback means retrying a refused request on another model, and the most common reason that a refusal still comes back is that the other models refused too. The response you receive is then the last model's refusal, and the `model` field names that model.

It isn't the only possibility. Server-side fallback may exclude the category, default routing may have no recommended model, the fallback model may have been unable to run, or the request may have skipped fallback. Find the cause in the response, and retry on another model yourself if the refusal category allows it.